Could a bedtime-story app show a child a paragraph with a sentence missing from the middle? Its developer has learned that Claude Managed Agents may drop live-preview fragments under load and has started writing gap-detection code.

That code is unnecessary. When the server sheds `event_delta` events for a message, the client receives a contiguous run from the beginning and then no more deltas for that event. Joining fragments in arrival order, keyed by event and content index, always yields a prefix of the buffered event's `content[index].text`. In Python:

```python
if ev.type == "event_delta":
    key = (ev.event_id, ev.delta.index)
    buf[key] = buf.get(key, "") + ev.delta.content.text
```

The prefix may be partial, so the story can pause early, but it has no holes. The finished text comes with the buffered `agent.message`, which replaces the contents of `buf` for that `id`.